The ai-governance-legal cold-start interview, the plugin's setup conversation in Anthropic's claude-for-legal repository, adds advice for non-lawyers without regular attorney access. It calls the professional regulator's referral service the fastest starting point for finding a lawyer. That means the state bar in the US, the SRA or Bar Standards Board in England & Wales, the Law Society in Scotland, Northern Ireland, Ireland, Canada or Australia, or the local equivalent. Many offer free or low-cost initial consultations, the script says. It also points small businesses to local law school clinics and SCORE mentors, and individuals to legal aid organizations.